Description, in the AI Fluency Framework, is the competency of communicating effectively with AI. It involves clear communication that bridges a person's intentions and the AI's capabilities. The Claude Academy course "AI Fluency: Framework and Foundations" teaches Description as one of the framework's four core competencies, the 4Ds, alongside Delegation, Discernment, and Diligence.